Rebuilding a lab workstation from a minimal image, a university technician lists what must be present before students can use a Claude Code add-on that previews what `rm -rf` or a database migration would change.

That add-on is the Blast Radius mod from anthropics/claude-code-playground, and its list is short because it calls tools already on the machine. It needs `bash`, `git`, `find` and `du` on the `PATH`. For migrations it also needs the project's own tool, for example `python3 manage.py showmigrations`, since that is how it lists the pending ones.

There are no packages to install, no environment variables to set and no configuration to write. The technician confirms that the four commands are on the `PATH`, checks that each course project's migration tool is available, and installs Claude Code 2.1.287 or later.